**How to withdraw an outstanding invite in Claude Enterprise**

Suppose that a candidate declined an offer after being invited to your Claude Enterprise (claude.ai) organization. The Admin API can find the invite and cancel it. These steps use the Python SDK and an Enterprise Admin API key.

**Step 1: Find the invite.** `GET /v1/organizations/invites` needs `read:members` and returns the newest invites first. Without a filter, it includes all three states: `pending`, `accepted` and `expired`. To narrow the results, add the `statuses[]` query parameter once for each state that you want, such as `statuses[]=pending`.

```python
client = anthropic.Anthropic()

for invite in client.organization.invites.list(limit=20):
    print(f"{invite.id}: {invite.email} ({invite.status})")
```

**Step 2: Check its current state.** `GET /v1/organizations/invites/{invite_id}` returns a single invite and also needs `read:members`.

```python
invite = client.organization.invites.retrieve("invite_01QrStUvWxYzAbCdEfGhIj")
print(f"status: {invite.status}")
```

**Step 3: Withdraw it if it is pending.** `DELETE /v1/organizations/invites/{invite_id}` requires `write:members`. A successful call deactivates the link in the invitation email.

```python
if invite.status == "pending":
    deleted_invite = client.organization.invites.delete(invite.id)
    print(f"id: {deleted_invite.id}")
```

The status check matters because only pending invites can be withdrawn. Deleting an `accepted` invite returns 400. That person has already joined, so remove the member instead. Deleting an `expired` invite returns 400 as well.